The `networkPolicy` block configures the egress policy of the Claude Enterprise MCP tunnel Helm chart. Leave it out of `values.yaml` unless you use that policy. On a new install behind a forward proxy, its `anthropic` key takes the proxy's port in `port` and the proxy's IP ranges in `cidrs`:

```yaml
networkPolicy:
  egress:
    enabled: true
    anthropic: {port: 3128, cidrs: [10.20.0.15/32]}
    mcpServers:
      - {labels: {app: docs-mcp}, namespace: docs, port: 8080}
      - {cidr: 10.0.12.7/32, port: 9000}
```